Finding out which tags a particular project carries takes one read request in the Claude API. The caller fills in `{claude_project_id}` with the project's ID and sends GET to that project's `/tags` path under `/v1/organizations/apps/projects`. This retrieval is listed among the Apps endpoints of the beta organization reference, where it is called Get Project Tags.

```
GET /v1/organizations/apps/projects/{claude_project_id}/tags
```